**Q: Our host already has a tool that loads skills by name, and it works fine. Why would I switch to server plus URI, and do I need a second tool for MCP skills?**

Keep one tool and extend it. The illustrative host design in SEP-2640 (MCP Skills Extension, created 2026-04-23) keys its `read_skill` loader by `server` and `uri` so that a skill URI can be used wherever it turns up. The user, a server's instructions or another skill's `SKILL.md` may hand the model a URI, and the model passes it straight in, without mapping it back to a display name that the host may have qualified to resolve a collision. Add `server` and `uri` to your existing name-keyed tool instead of creating a parallel one. For local skills, you may reserve a `server` value for the local origin and pass the `SKILL.md` path as `uri`.